# How to render a remote screen share with the Zoom Video SDK Canvas API on Windows

These steps follow the C++ example in the Windows Video SDK guide of the Zoom plugin for Claude. A *share action* is the `IZoomVideoSDKShareAction*` that the SDK passes to a callback, and `shareWindow_` is the window handle (`HWND`) where the share will appear.

**1. Override the callback.** Derive a class from `IZoomVideoSDKDelegate` and override `onUserShareStatusChanged`. Return at once if the share action is null, then read its status and type.

```cpp
void onUserShareStatusChanged(
    IZoomVideoSDKShareHelper* pShareHelper,
    IZoomVideoSDKUser* pUser,
    IZoomVideoSDKShareAction* pShareAction) override
{
    if (!pShareAction) return;

    ZoomVideoSDKShareStatus status = pShareAction->getShareStatus();
    ZoomVideoSDKShareType type = pShareAction->getShareType();
    // act on status
}
```

**2. Skip shares already handled.** Keep a member `std::map<IZoomVideoSDKShareAction*, bool> activeShares_`. If the share action is already a key, do nothing, which prevents a duplicate subscription.

**3. Take the canvas from the share action.** Call `pShareAction->getShareCanvas()` rather than asking the user object, and stop if the result is null.

**4. Subscribe and record the result.**

```cpp
if (activeShares_.find(pShareAction) != activeShares_.end()) {
    return;
}

IZoomVideoSDKCanvas* shareCanvas = pShareAction->getShareCanvas();
if (!shareCanvas) {
    return;
}

ZoomVideoSDKErrors ret = shareCanvas->subscribeWithView(
    shareWindow_,
    ZoomVideoSDKVideoAspect_Original
);

if (ret == ZoomVideoSDKErrors_Success) {
    activeShares_[pShareAction] = true;
}
```

The aspect value `ZoomVideoSDKVideoAspect_Original` displays the whole of the shared content, with letterboxing if needed. A return of `ZoomVideoSDKErrors_Success` signals that the subscription worked, and only then does the example add the share action to the map. A failed attempt leaves the map unchanged.